Artemis uses Claude to build its security product as well as inside it. Anthropic's case study reports that 100% of Artemis engineers work with Claude Code as a core part of their development workflow. Over 300 custom Claude skills encode the team's operational playbook, from creating new detectors to managing infrastructure and reviewing code. Internal tools become product features, which the case study calls a flywheel between engineering velocity and product capability.